**Q: I've written plenty of Claude Agent SDK code with `query()`. For the V2 Session API, I figure I still hand the prompt to the thing I loop over, so it goes into `stream()`. Right?**

No, the prompt moves out of the loop. The V1 pattern is `for await (msg of query({prompt}))`, where the prompt goes into the same call that you iterate. The V2 Session API (`unstable_v2_*`) uses two steps: first `await session.send()` with your message, then `for await (msg of session.stream())` to read the response. In TypeScript it looks like this:

```typescript
await using session = unstable_v2_createSession({ model: 'sonnet' });
await session.send('Hello!');
for await (const msg of session.stream()) { /* ... */ }
```

Here `'Hello!'` is the argument of `send()`, and `stream()` is called with no arguments.